**After running the foundation step of the clinical-trial-protocol skill, where can I look to confirm which template it chose and where that template came from?**

Open `waypoints/intervention_metadata.json`. Step 2 (Clinical Protocol Foundation) of the clinical-trial-protocol skill in anthropics/healthcare stores its template selection there in two fields. The field `protocol_template` holds the path, which is either `assets/[name].md` or the path the user provided. The field `template_source` records the origin and takes one of two values, "directory" or "user_provided". A template picked from the `assets/` directory would be recorded in this shape, with `[name]` standing for the file's name:

```json
{
  "protocol_template": "assets/[name].md",
  "template_source": "directory"
}
```

For a custom template supplied in Step 0, you would instead see the user's path and "user_provided".